**Briefing for teams automating Plugin releases with the Claude API**

*Two upload endpoints.* The organization Plugins resource separates a first release from later ones. Create Plugin makes a new organization-owned Plugin, and the files uploaded with the call form its first version. Create Plugin Version adds to an organization-owned Plugin that already exists, again by uploading the files of the new version.

```
POST /v1/organizations/plugins
POST /v1/organizations/plugins/{plugin_id}/versions
```

*What members receive.* A version added with Create Plugin Version becomes the one served to members. The exception is a Plugin whose served version has been pinned, meaning fixed to a chosen stored version. In that case the upload does not change what members are served.

*Name conflicts.* The resource defines the error `plugin_name_taken`, with HTTP status 409, for a name that the plugin marketplace already holds. Its details type, `PluginNameTakenErrorDetails`, has a `plugin_id` field identifying the Plugin that holds the name. That field is an optional string or null and can be absent, so a release script has to cope without it.

*Stored but not ready.* The error `registration_pending`, with HTTP status 503, reports that a Plugin version was stored but cannot yet be used in claude.ai. Its details type, `RegistrationPendingErrorDetails`, carries two strings, `plugin_id` and `plugin_version_id`, which together identify what was stored. A script can record both values to keep track of the stored Plugin and version.